**A labeled price instead of a bare number**

What Claude receives after a quote calculation in Anthropic's Python insurance chatbot is a short sentence that includes a dollar sign, two decimal places and the billing period:

```python
return f"Quote generated: ${premium:.2f} per month"
```

The app places this string in the `tool_result` block that reports tool output to the Claude API. Only `get_quote` is recognized. A request naming a different tool produces no result string and stops at `Exception("An unexpected tool was used")`. Both the formatting and the name check belong to the method `handle_tool_use`.